**Q: In my Agent Skill I just wrote "Use the pdf library to process the file." A teammate flagged it in review. What's wrong with that line?**

It assumes the package is already installed, and it never says which package is meant. A Skill should be explicit about dependencies: name the package, give the install step, then show Python usage.

````markdown
Install required package: `pip install pypdf`

Then use it:
```python
from pypdf import PdfReader
reader = PdfReader("file.pdf")
```
````

List every required package in the Skill's instructions and verify that each is available. Platform matters here: on claude.ai, Skills can install packages from npm and PyPI, but on the Claude API the code execution environment has no network access and no runtime package installation, so check availability in the Code execution tool documentation.